Aiko gave each agent in her market-research pipeline its own stopwatch. Helpers started late in a job reported zero seconds elapsed, although the customer had already waited three minutes.

The Claude Cookbook notebook "Multi-agent teams under latency pressure and budgets" (Python, Messages API, default model `claude-fable-5-1`) makes time belong to the team. Its `run_team` function creates one `Hub`, which holds inboxes, counts and the log, and one `TeamClock` for everyone:

```python
hub, clock = Hub(), TeamClock(budget)
show_clock = latency_pressure or budget is not None
```

The clock is shown only when latency pressure or a latency budget is set; the default run has no clock line. A helper spawned three minutes in sees `[elapsed 182s]` on its first turn. While running, `run_team` prints a progress line every `PROGRESS_EVERY` seconds, and it returns the answer, the wall-clock seconds, per-agent tool-call counts and the full log.